A university research group is moving from one identity provider to another. Lena, who administers its Anthropic organization, plans to edit each existing federation rule so that it points to the new provider and then retire the old one.

That edit is not possible in the Claude API, because a federation rule's issuer cannot be changed. The old provider is a federation issuer, meaning a registered external OIDC identity provider, and the Archive Federation Issuer endpoint returns 400 while any live (non-archived) rule references it.

Lena has to deal with the rules first. She archives the rules that reference the old issuer, or she recreates them against another issuer. Once no live rule refers to the old issuer, she calls `POST /v1/organizations/federation_issuers/{federation_issuer_id}/archive` with an OAuth access token that has the `org:admin` scope; an Admin API key is not accepted.